**Does the tunnel's CA need a bigger key than its server certificate?**

No higher minimum is set for either one. An RSA key of at least 2048 bits qualifies, as does ECDSA on P-256 or larger, provided the signature uses SHA-256 or something stronger. Neither certificate may be outside its validity period. Teams issuing from their own PKI find these conditions, stated equally for the certificate authority (CA) and the proxy's server certificate, in the certificate requirements of MCP tunnels on Claude Platform (research preview).